Team and Enterprise were the two Claude plans named in a Dec 10, 2026 changelog announcement from Anthropic about reorganized navigation for organization-level settings. According to Anthropic, the change was still rolling out to those plans on that date. What changed was the menu in Organization settings, and the Claude changelog is where the company published the news.